In most cases, the set of tool categories and sub-agents that a custom agent needs settles early, while the system prompt keeps needing attention. A participant in Anthropic's agent-sdk-workshop who is deciding where to spend the remaining time should therefore put more iterations into prompt tuning than into swapping components. That guidance is the third step of the suggested approach for the Freeform ("Build Your Own") breakout.